**Q: I'm tired of typing `claude --chrome` every time. Can Claude Code just always hook up to my browser?**

Yes. Claude Code has an **Enabled by default** setting for its Chrome integration, which works through the Claude in Chrome browser extension. Once it's on, you no longer need to pass `--chrome` at launch.

You can change it from either interface:

- In the CLI, run `/chrome` and select the option that turns Chrome on by default.
- In the VS Code extension, type `/chrome` in the prompt box and turn on the **Enabled by default** switch.

The CLI and VS Code share this one setting, so changing it in one place changes it for both. Keeping it on increases context usage, because the browser tools and their instructions stay loaded.